Is there a separate beta flag to switch on before sending a rubric-graded goal, or outcome, to a Claude Managed Agents session? There is not. Outcomes require nothing beyond the beta header that session calls already carry. When you work through the SDK, that header is set for you on all methods under `client.beta.sessions.*`, including session creation and event sending. Its value is `managed-agents-2026-04-01`.